# A Pairing Conversation About Repository Skills

Two developers are setting up a Claude Managed Agents session (beta `managed-agents-2026-04-01`) on a cloud sandbox. It mounts their monorepo as a `github_repository` resource so that the agent can use skills, meaning on-demand instruction folders, stored with the code.

**Priya:** Our `deploy` skill is in `packages/api/.claude/skills`. Will the agent be told about it?

**Tomás:** The scan won't discover it. It covers the root `.claude/skills` directory and nothing else. A package-level one can still surface once the agent reads files under that subtree, but I'd move it to the root.

**Priya:** And the old top-level `skills/` folder?

**Tomás:** Missed, because it's outside `.claude`.

**Priya:** Once `deploy` is at the root, what does the agent know about it?

**Tomás:** It sees the name, the description and the sandbox path. When a task matches, it reads `SKILL.md` plus any scripts or resources the skill ships.

**Priya:** The infrastructure repository is mounted too, and it has its own `deploy` skill. Do I have to rename ours?

**Tomás:** No. Both are available, and each is announced with its own path. A name shared with a skill attached to the agent is handled the same way.

**Priya:** I'm making the move on a feature branch. Which copy does the session read?

**Tomás:** The state checked out at session start. If the resource's `checkout` names your branch or a commit, skills come from there. With nothing named, they come from the default branch, where your move hasn't landed yet.

**Priya:** So I set `checkout` to my branch before starting the session.

**Tomás:** Yes, and push the move first.